The dedupe command in the anthropics/claude-code repository, `.claude/commands/dedupe.md`, moves to summarizing and searching once an issue passes its initial eligibility check. In step 2, Claude uses an agent to view the GitHub issue and asks that agent to return a summary of it. In step 3, Claude launches 5 parallel agents that search GitHub for duplicates of the issue, using diverse keywords and search approaches.